**Q: I'm new to this. Our gateway wants a client certificate and it's signed by our internal CA. How do I get the certificates to Claude Code when our launcher sandboxes it on macOS?**

Hand them over as files. In a Claude Desktop on 3P corporate launcher that has its own sandbox on macOS, export these variables where they apply:

- `CLAUDE_CODE_CLIENT_CERT` and `CLAUDE_CODE_CLIENT_KEY`, when the gateway asks for a client certificate
- `NODE_EXTRA_CA_CERTS`, when the gateway's certificate authority belongs to your organization

Both cases describe your setup, so export all three. A launcher's `sandbox-exec` profile gives the commands that Claude runs the same access as Claude Code, which means those commands can read the certificate files. Use a client certificate issued to that one device or user.